**Q: New to this. I've installed the dependencies for Anthropic's Email Agent Demo, but where do my API key and mail login go?**

They go in a file named `.env`, which holds the environment variables that the app is configured with. The Email Agent Demo, Anthropic's sample email client built on Claude and the Claude Code SDK, includes a template called `.env.example`. From the `email-agent` folder, copy it:

```bash
cp .env.example .env
```

Then open `.env` in an editor and enter your Anthropic API key and your email credentials. Whatever you type there is stored as plain text. That is one of the reasons why the demo should only be run locally on your personal machine and should never be deployed to production.